Three of the Specialized Access security requirements in Anthropic's Cyber Verification Program can be met by a government customer through its authorization: Managed Devices and Malware Protection, Background Checks, and Incident Procedure. To get this treatment, the customer relies on either a FISMA Authority to Operate that comes with an annual independent Inspector General assessment against NIST SP 800-53, or an equivalent national scheme. Nothing beyond those three is covered, so the remaining requirements stay in force. The rule that allows this is named Government Entities.